**Which copy of a self-hosted memory counts**

During a self-hosted Claude Managed Agents session, memory exists both as files under `/mnt/memory/` in the sandbox and as data held by Anthropic. The second is authoritative. To follow what the agent did with its memory, watch the event stream, where each memory read or write shows up as a regular tool event. To look at stored content, change it, redact it or use its versions, rely on the same features as for cloud sessions, including the Console for viewing and editing. All of them act on the Anthropic-side memory store.